To fill the columns of an error dashboard, the developer of a wedding-planner email drafter turns each Claude API exception into a string and picks it apart with regular expressions. The parsing is fragile and unnecessary.

In the latest Anthropic Python SDK, `anthropic.APIStatusError`, the class for error responses, carries each piece as an attribute:

- `status_code` is the HTTP status.
- `type` is the response's `error.type`.
- `api_message` is `error.message`.
- `error_code` is `error.details.error_code`, if any.
- `details` is `error.details`, if any.
- `request_id` is the request's ID.

```python
client = anthropic.Anthropic()

try:
    client.messages.create(
        model="claude-opus-5-6",
        max_tokens=1024,
        messages=[{"role": "user", "content": "Draft a note to the florist."}],
    )
except anthropic.APIStatusError as e:
    row = [e.status_code, e.type, e.api_message,
           e.error_code, e.details, e.request_id]
    print(row)
```

Not every error has details or an error code, so the dashboard should allow those two columns to be empty.